The approve endpoint of the Spend Limits API, `POST /v1/organizations/spend_limit_increase_requests/{id}/approve`, acts on a pending increase request, which is a member's ask for a higher spend limit. It writes a per-user spend limit for the requester at the `amount` the admin sends, and it moves the request to `approved`. The admin has to choose that figure because the request holds no requested amount. Access is limited to Claude Enterprise organizations, and the Enterprise Admin API key must have the `write:spend_limits` scope.